Between appointments, a heating contractor has a minute to check a drafted reply, but he cannot remember what the customer originally complained about.

The review-reputation skill in Anthropic's Small Business plugin has Claude present each draft with the review it answers, so the owner judges them together. The template shows star rating, platform, date, reviewer and review text, then the draft and a closing question:

```
★☆☆☆☆  Google · Jul 12 · Dana R.
"Waited nine days for a part and had to call three times to get an update."

Draft reply:
  Nine days for a blower motor is too long, and you shouldn't have had to
  chase us for updates. We've changed how we order parts so this doesn't
  repeat. Call me directly at 555-0142 and I'll make the wait right. — Ray

Post this, edit it, or skip it?
```

The contractor chooses one of those three options.